Tokyo, Melbourne, Stockholm, Ireland, N. Virginia, Ohio, and Oregon are the locations where Claude in Amazon Bedrock can route directly to a single region without an inference profile. Their region codes, in the same order, are `ap-northeast-1`, `ap-southeast-4`, `eu-north-1`, `eu-west-1`, `us-east-1`, `us-east-2`, and `us-west-2`. The endpoint-type label that identifies this capability is "In-region only".